# Correcting Claude Tag: edit its memory or write an instruction

Claude Tag, Claude's presence in Slack channels on Team and Enterprise plans, carries two things from session to session in a channel: memories it records while working, and Channel instructions that people write on the channel's Configure page. Instructions are read in every session there and outrank channel memory.

**A remembered fact is wrong or stale.** Ask Claude Tag in the channel what it remembers and correct it; anyone in the channel can curate memory this way. An Owner can also work on the store directly: the ⋯ menu on a workspace's or channel's page offers **View memory files**, where the store can be read, edited, or deleted.

**A behavior should hold every time.** Put it in Channel instructions as short, plain sentences. In this example for a pilot channel, each sentence does one job:

| Instruction | Job |
|---|---|
| "Keep answers short and cite the dashboard you used." | Tone |
| "Only take on reporting questions for this team." | Scope |
| "Route anything about customer contracts to a human." | Handoff |
| "Never touch production configs." | What is off limits |

**Two shortcuts fall short of a cleanup.** Removing a memory file doesn't remove transcripts, because memory files and transcripts are separate records. Flipping a channel between public and private leaves already-saved content where it is, so a note that a public channel added to the shared workspace memory stays there after the channel goes private. Deleting Claude Tag's stored data is done at the workspace or channel level.